**Claude can't send or create anything in Microsoft 365 for a member**

A member may lack the tools for sending email or updating files through Claude's Microsoft 365 connector. Two conditions need checking first. The tenant needs consent from a Microsoft Entra administrator to the updated permission set with write scopes, and the tools must be turned on in the connector configuration or granted through a role-based access policy covering that member. After that, the member disconnects Microsoft 365 in Customize > Connectors and connects it again. These steps address missing write tools.